Kenji added an "Install in VS Code" link for his Claude Code plugin to the project's README on GitHub. In the rendered page the link shows up as ordinary text, and he has rewritten the Markdown three times looking for a typo.

There is no typo to find. GitHub renders the Claude Code VS Code extension's `install-plugin` link as plain text. When sharing that URL on GitHub, Kenji should place it inside a code block:

```text
vscode://anthropic.claude-code/install-plugin?plugin=code-review&marketplace=anthropics/claude-plugins-official
```

This example targets `code-review` in Anthropic's official marketplace, so he substitutes his own `plugin` name and `marketplace` source. When a reader opens the URL, VS Code starts or takes focus and the plugins dialog shows that plugin's scope choice. Nothing is installed before the reader picks a scope.